**A coworker swears that Claude's bash tool is only reachable through the SDK's beta namespace. True?**

That describes the old version, `bash_20241022`, and nothing newer. The old version carries three limits. It works with exactly one model, the October 2024 Claude Sonnet 3.5, which is retired. Each request that uses it must send the header `anthropic-beta: computer-use-2024-10-22`. And the SDK offers it only under its beta namespace, which is probably what your coworker remembers.

For anything you build now, choose `bash_20250124`. It is the current version, it needs no beta header, and every model from the retired Claude Sonnet 3.7 onward accepts it, including all current Claude models. The tool definition is `{"type": "bash_20250124", "name": "bash"}`.